**Constrained products in the Cyber Verification Program**

Anthropic runs the Cyber Verification Program (CVP), and through it organizations can apply to offer certain types of cyber products built on Claude. Anthropic announced in the Claude changelog that the program had begun taking one category of these applications, called constrained product applications.

The word "constrained" describes how much contact the end customer has with the underlying model. In a constrained product, customers use something the organization built for defensive security work, and two limits apply to those customers: they can't direct the model, and they can't see its raw output. The customer works with the product that the organization designed.

Two conditions came with the announcement. The applications that CVP is accepting are for Defense Access, and data retention is required for products of this type.

The term implies a counterpart, the unconstrained product. At the time constrained applications opened, applications for unconstrained products were not yet available, so the constrained category was the one an organization could apply for.

In the Claude changelog, the entry is filed under the Safeguards feature and the Security department. It is tagged for two account types, Enterprise and API.